**Q: I came across something called deal-screening in Anthropic's financial-services repo on GitHub. What does it actually do?**

It's a skill in the private-equity vertical plugin of the anthropics/financial-services repository. Its job is to screen inbound deal flow quickly against a fund's investment criteria. The inputs are CIMs (confidential information memoranda), teasers and broker materials. The skill has Claude extract the key deal metrics, run them through a pass/fail framework and produce a one-page screening memo. As the repository's README states for everything it contains, the output is draft analyst work product for a qualified professional to review, and it is not an investment recommendation.